A developer builds a general document-summarizing service on Claude through Amazon Bedrock. While planning an option that keeps retained prompts and responses in customer-controlled storage, he is listing which kinds of traffic can be routed through it and which existing agreements matter.

That option is Enterprise Frontier Safeguards (EFS), and on Amazon Bedrock it has two health-data limits for his list.

First, EFS must not be used for traffic that includes protected health information (PHI). Holding a Business Associate Agreement (BAA) with the cloud provider does not change this rule.

Second, an agreement with Anthropic affects availability. If the company has a BAA with Anthropic, EFS is not currently available for its organization on Amazon Bedrock.

Before applying to offer EFS to customers, he checks whether any traffic would contain PHI and whether his company has signed a BAA with Anthropic.